Weeks into a family-history project, a hobbyist's archive login turns up in an unexpected place. The genealogy assistant runs on the Claude API, and the compaction block that stands in for the older turns has carried the password forward.

When a compaction block contains a secret, injected text, or personal data that must be deleted, the developer deletes that block and starts the conversation from a summary of their own, written without the text. The password also comes out of any other message or summary that holds it.

One step remains. Claude's `thinking` and `redacted_thinking` blocks can restate the password, and their contents can't be read or edited, so each one after the place where the text first appeared is deleted. Sending `prefix_mismatch_behavior: "drop_block"` does not replace this step, since it leaves those blocks in the stored history.